**Which skill in the Automations.app LinkedIn plugin plans a swipe-through slide post?**

Use `linkedin-document-carousel-outline`, one of the 12 skills in the LinkedIn Posts Skills - Automations.app plugin on the Claude marketplace. According to the plugin's listing, it prepares a slide-by-slide outline for a LinkedIn document post or a PDF carousel. The outline is meant to convey one useful professional concept, so it suits a single focused idea carried across several slides. The listing also specifies that the concept is conveyed with accessible text and with evidence. What the skill is described as producing is the outline of the carousel, organized one slide at a time.